Dmitri manages a warehouse whose shipping counts keep drifting. His carrier says everything went out, and his internal dashboard shows green. Both could be wrong, and both would look fine if they were the source of the trouble.

The plugin "What If the Detective Built This," listed in the Claude marketplace and credited to Lex, addresses this in its description. The listing says that every party that could cause or hide the problem is "checked against a record it does not control." It names the user's own monitors, dashboards and vendors as included in that check. In Dmitri's case, the carrier's claim would be compared with a record the carrier doesn't control, and his dashboard would get the same treatment. He would request this review by asking to have the Detective take a look.